Running an nf-core pipeline for RNA-seq, WGS/WES or ATAC-seq is the task of the Nextflow Pipelines skill in Anthropic's bio-research plugin. Getting output from a lab instrument into Allotrope ASM format falls to the Instrument Data Converter skill. When the question is which research problem to choose, the plugin supplies a systematic framework through its Scientific Problem Selection skill.